**Troubleshooting: the Claude feature doesn't match the task**

*Symptom: You wanted a detailed, cited report and are trying to assemble it from quick lookups.*
Switch to Claude's research feature. Research synthesizes information from many sources, across the web and your integrations, into an in-depth report. The final report is longer and carries proper citations. Jobs that fit include a comparison of business competitors, an update of stale internal documents using web information, and help prioritizing or acting on items from your calendar and email.

*Symptom: You are reaching for web results on a problem that is really about reasoning.*
Debugging code, solving a math problem, and analyzing a philosophical concept are complex reasoning tasks that don't call for recent information from the web. Claude's extended thinking excels at them because it lets Claude weigh multiple angles before it concludes. Requests like "optimize this algorithm for better performance" and "analyze the bioethics of organ donation from multiple perspectives" fall into this category. When you have no wish to search the web or draw on integrations and only want more thought applied to the query, extended thinking alone is the best choice.

*Symptom: You need information from the web but want more say over what Claude looks for.*
Use Claude's web search. It is helpful when you want to steer: you state generally what to search for, while Claude still runs the searches and analyzes the results for you.

*Symptom: You are unsure which feature applies at all.*
Claude offers three capabilities for finding information and solving problems, namely web search, extended thinking, and research. Each serves a different need, and extended thinking can be combined with research.